**Advisor nudge: the intended executor family**

Nudging is a client-side technique for the advisor tool, a beta Messages API feature (header `advisor-tool-2026-03-01`) in which a faster executor model consults a higher-intelligence advisor model mid-generation. It is designed for Haiku executors that finish their first assistant turn without calling the advisor: the application adds a short reminder as a user message ahead of the second assistant turn. Its value depends on the model family. Anthropic's testing found that Claude Haiku 4.5 task pass rates rose by roughly 7 percentage points, Sonnet pass rates did not measurably change, and Opus pass rates fell slightly.